Sofia's internal assistant can't look up inventory, so she copies query results into the prompt by hand before each question. She wants Claude to work with her own functions during a conversation.

That subject is tool use, and the Claude Academy course "Claude on Google Cloud" devotes its "Tool use with Claude" module to it. The lessons cover tool functions and tool schemas, then handling message blocks and sending tool results. From there they move to multi-turn conversations with tools and using multiple tools. The module finishes with four specific topics: the batch tool, tools for structured data, the text edit tool and the web search tool. Sofia's inventory lookup would start with the tool function and schema lessons. The course uses Claude Haiku 4.5 through Google Cloud's Vertex AI.